**`pg_dump` prompts for a password nobody remembers**

*Question:* The person who installed self-hosted Claude Managed Agents on our Kubernetes cluster has left. I'm testing `pg_dump` ahead of the upgrade and it wants the database password. It was a default install. Where would that be?

*Answer:* Look in the Kubernetes Secret named `cma-server-db`. A default install of self-hosted Claude Managed Agents stores the database password there. Use it to verify, from the machine where you will run the upgrade, that `pg_dump` connects to your database before the upgrade begins. That location describes the default install only, so a deployment set up differently may keep the password elsewhere. While testing, also make sure your `pg_dump` has the same major version as the database server (16 or later), or a restore can fail.